**Claude apps gateway during a Postgres outage**

The Claude apps gateway stores its state in Postgres, yet its process can still serve inference to signed-in developers when Postgres goes down. Bearer tokens validate locally with the JWT secret, and session refreshes don't touch the store. Whether those developers actually keep working depends on how your orchestrator handles readiness. New sign-ins are different: they fail until Postgres recovers, because the device flow and its rate-limit counters live in Postgres.